A high school teacher on a paid Claude plan wants Claude to assemble a full unit plan rather than answer questions about it. She searches for a separate app or page for handing off bigger jobs and finds none.

She doesn't need one. On desktop, web and mobile, chat and Claude Cowork share one home, so conversations and delegated multi-step tasks begin in the same place. She finds the message box, selects "Cowork," and describes the unit plan. When she later wants an ordinary back-and-forth, she selects "Chat."

Two cases differ. If her message box shows no "Chat" and "Cowork" options, she has the new Claude experience that combines the two, and every conversation can take on a Cowork task. In the Claude in Chrome side panel, opening the panel starts a Cowork session directly.